**Customer access token: tied to one user profile**

A customer's access token, the OAuth token your app holds for a linked customer in Claude Platform linked billing (beta), works with that customer's user profile only. If a Claude API request uses the token and names some other profile, it's rejected with `400 invalid_request_error` and no error code. Name only the profile of the customer whose token you're sending. Requests with such a token can also skip the `anthropic-user-profile-id` header.